**Could someone give me the recovery sequence for a failed connect token switch on Docker Compose? The temporary second tunnel client for our Claude Enterprise MCP tunnel didn't take over, and I'm unsure where to resume.**

Work in the same shell as the switch, where `$NEW` is the second tunnel client's container ID, and follow four steps in order:

1. Read the cause with `docker logs "$NEW"`, then run `docker rm -f "$NEW"`.
2. If you can't correct the cause immediately, store the old token in `data/connect-token` again, because the old tunnel client reads that file if it restarts.
3. Correct the cause. When the log says `at capacity`, follow the guidance titled "The tunnel is at capacity".
4. Repeat the switch from its first step, **Store the new token**, which writes the new token to `data/connect-token`.